# Worked example: a Clinical Trial Forecast run with web search and attached files

Consider a run of Anthropic's Clinical Trial Forecast skill (anthropics/life-sciences repository) in which the person attached some documents and allowed web search, but the run has no registry connector and no web fetch. The placeholder id NCT01234567 stands for a trial whose record has to be built. The steps follow the skill's `reference/sources.md`.

**Finding the trial.** Claude first searches for `NCT01234567`, the trial's NCT id, which is its registry identifier. Suppose a result reveals the trial's acronym and title. Claude then searches for those too.

**Listing related trials.** Suppose one group's query covers completed phase 3 trials in a condition. Claude runs a few searches that pair the condition, or the drug, with that status and phase, such as "<condition> phase 3 completed trial NCT". Only NCT ids that show up in the results go on the list.

**Citing the facts.** Each fact carries an inline bracketed citation, chosen by where it came from:

- A registry fact about the trial cites its NCT id: `[NCT01234567]`.
- A paper can be cited by PubMed id, as `[PMID 12345678]`, or by DOI, as `[DOI 10.xxxx/yyyy]`.
- A web page, such as a sponsor's release, takes the form `[URL https://...]`.
- An attached protocol that has no identifier of its own is cited by its file path: `[URL sources/docs/<name>]`.

NCT id, PMID, DOI and URL are the four citation forms. The path citation for an attached document reuses the URL form with a local path in place of a web address.